**Can someone show a before and after of the Python computer use call, Claude Opus 5 versus Claude Opus 5.6?**

On Claude Opus 5, the Python SDK call went through the beta client and described the screen:

```python
client.beta.messages.create(
    model="claude-opus-5",
    max_tokens=4096,
    betas=["computer-use-2025-11-24"],
    tools=[{
        "type": "computer_20251124",
        "name": "computer",
        "display_width_px": 1024,
        "display_height_px": 768,
    }],
    messages=[{"role": "user", "content": "Open the display settings."}],
)
```

Here is the same request for Claude Opus 5.6 on the Claude API:

```python
client.messages.create(
    model="claude-opus-5-6",
    max_tokens=4096,
    tools=[{"type": "computer_toolset_20260801"}],
    messages=[{"role": "user", "content": "Open the display settings."}],
)
```

Three things disappear: the beta header, the tool's `name`, and the display dimensions. The entry carries only its type. Keeping the old `computer_20251124` entry isn't an option, because Claude Opus 5.6 answers it with a 400 error. Your agent loop needs updates too, such as handling every `tool_use` block in a turn.